**A 400 error after dropping a finished tool**

A coding agent answered `run_tests` with a `running` result, delivered the final outcome later, and then removed `run_tests` from its request because the work was done. The Claude Messages API rejects that request with a 400 error. Completing the call doesn't release the tool: with async tools, each subsequent request in the same conversation still has to include its definition in `tools`.